**Annotated listing: the header of a nightly Batch API job in Java**

A scheduled job sends product descriptions to Claude through the Batch API and later collects the results. It is written with the Claude API Java SDK, and its imports fall into four groups.

```java
// 1. Clients
import com.anthropic.client.*;
import com.anthropic.client.okhttp.*;

// 2. Batch API
import com.anthropic.models.messages.batches.BatchCreateParams;
import com.anthropic.models.messages.batches.BatchResultsParams;
import com.anthropic.models.messages.batches.MessageBatch;
import com.anthropic.models.messages.batches.MessageBatchIndividualResponse;

// 3. JSON
import com.anthropic.core.JsonValue;

// 4. Exceptions
import com.anthropic.errors.AnthropicServiceException;
import com.anthropic.errors.NotFoundException;
import com.anthropic.errors.RateLimitException;
```

**Group 1** brings in the SDK's client classes, `AnthropicClient` and `AnthropicOkHttpClient`. Their import prefixes are `com.anthropic.client` and `com.anthropic.client.okhttp`. Two lines are written because a Java wildcard import covers a single package and does not reach into subpackages.

**Group 2** lists four batch classes: `BatchCreateParams`, `BatchResultsParams`, `MessageBatch` and `MessageBatchIndividualResponse`. They have a subpackage to themselves, `com.anthropic.models.messages.batches`. A line such as `import com.anthropic.models.messages.*;` would therefore leave all four unresolved, even though the package names share a beginning.

**Group 3** takes `JsonValue` from `com.anthropic.core`. Should the job later need `JsonField` or `JsonSchemaLocalValidation`, those come from that same package, and only the last part of the import changes.

**Group 4** lets the job write `catch` clauses for particular error types. `RateLimitException`, `NotFoundException` and `AnthropicServiceException` are typed exceptions, and `com.anthropic.errors` is where they and the SDK's other typed exceptions are defined.